To add a new agent in the beta Claude Managed Agents API for Amazon Bedrock, a client calls the Create Agent operation, which is `POST /anthropic/v1/agents`. To get a list of agents, it calls List Agents, which is `GET /anthropic/v1/agents`. Both operations share one path and differ in method.

```
# Create Agent
POST /anthropic/v1/agents

# List Agents
GET /anthropic/v1/agents
```